Each model has a thinking `type` that it uses when a request omits `thinking`, and a Claude API fallback attempt sometimes reverts to it. One trigger is an explicit `null` for `thinking` in the `fallbacks` entry. With the entry's field omitted, the others are a `/v1/messages` request that sets no `thinking` and a substitute `model` that doesn't support the request's type, although an unsupported `between_tools` becomes `disabled` if the model supports that. Where the model allows it, `thinking.display` from the request carries through. These rules belong to the `server-side-fallback-2026-07-01` beta header.